A couple nearing retirement keeps asking their advisor, Helen, what their money might look like in later years. She accepts Claude's offer of a projection and wants to know where the numbers come from.

The `/pre-meeting` skill in Anthropic's Claude for Financial Advisors plugin requires each further analytics read to be the analytics platform's own. A wealth projection is reported as percentile bands simulated from forward assumptions, labeled a hypothetical range and never a forecast or a plan result. The planning platform's probability of success, where there is one, stays its own figure. A peer or model comparison is made against the closest-model match that the allocation read returns, or against a model Helen names. If the platform has no read that returns what was asked, Claude is told to say so and leave it out, never replacing it with a read of its own.